Before a furniture retailer's internal inventory assistant moves under a newly offered layer of Claude safeguards, the developer gets two questions from procurement: is the offering generally available, and which paperwork governs it?

The offering is Enterprise Frontier Safeguards (EFS) on Claude Platform. On maturity, EFS is in beta, and the procurement record should say so. On paperwork, EFS is available under the retailer's agreement with Anthropic, such as the Internal use only terms, the Commercial Terms of Service (https://www.anthropic.com/legal/commercial-terms), and the Service Specific Terms (https://www.anthropic.com/legal/service-specific-terms).

The developer can send procurement those documents before any setup begins in the Claude Console. An assistant for staff also matches one of the limits on EFS: it is for the organization's internal use only, unless Anthropic approves the company to offer EFS to its customers.